# Problem set: web search arithmetic on the Claude API

Claude's web search tool gives the model access to current web content, and the Claude API bills it at $10 USD per 1,000 searches. Each problem asks for the search fee only.

**1. One search returns many results and another returns two. What do they cost?**
Each costs $0.01. A search is one use, whatever the number of results.

**2. An application makes 600 searches, and 50 end in an error. What is the fee?**
The fee is $5.50, for 550 searches. A search that fails with an error is not billed.

**3. A job sent through the Message Batches API makes 12,000 successful searches. What is the fee?**
The fee is $120, the same amount those searches would cost in regular Messages API requests. The schedule may differ: the Batches API throttles web search requests for each organization to protect shared capacity, so a large batch with many searches might take longer to complete.

**4. How many searches did the request with this `usage` object run?**

```json
{
  "usage": {
    "input_tokens": 6039,
    "output_tokens": 931,
    "server_tool_use": {
      "web_search_requests": 1
    }
  }
}
```

It ran one. The count is `web_search_requests`, nested in `server_tool_use` beside the token counts.

**5. Is $0.01 the full cost of the request in problem 4?**
No. The search fee is added to token usage, and search-generated content carries standard token costs. Search results are input tokens while Claude keeps searching within the turn, and they are input tokens again in later turns of the conversation. A follow-up turn that runs no new search adds no search fee, yet the earlier results still count toward its input tokens.